**Creating the profile for a direct EFS applicant in Go**

**Q:** I'm using the Claude API's Go SDK and can't find `access_type`. What's the field called, and what value does it take for a customer who applies to Anthropic for Enterprise Frontier Safeguards (EFS)?

**A:** In Go it's `AccessType`, the same as in C#. Java and PHP call it `accessType`, the CLI uses `--access-type`, and the base name is `access_type`. For a customer who applies directly to Anthropic, set it to `application` when you create the user profile. You create one only if the customer doesn't have a user profile yet. Ask how they use Claude, too: if the customer serves Claude to their own customers, you use two user profiles instead of one.